**My messages array is identical between two calls, yet none of it was read from cache. The only difference is an extra line in `system`. Shouldn't the messages still hit?**

No, because the messages are not cached independently of what precedes them. Prompt caching on the Claude API hashes the request prefix in a fixed sequence: `tools`, then `system`, then `messages`. A hit needs that prefix to equal a recent request's prefix byte for byte, up to the cache breakpoint. Your extra line alters the `system` portion, which yields a different hash, so the system prompt and every cached message after it miss together. The size of the edit is irrelevant; one sentence is enough. On models such as `claude-opus-5-6`, appending a `role: "system"` message to the end of `messages` avoids this.